**Q: Where do I see how Anthropic gets the signing keys for a federation issuer?**

Look at the `jwks` attribute on each item of the `anthropic_federation_issuers` data source, part of the Anthropic Terraform provider. JWKS stands for JSON Web Key Set, and this attribute describes how signing keys are obtained for signature verification.

It contains three nested attributes: `discovery`, `explicit_url` and `inline`. All three are read-only. The `discovery` attribute holds `discovery_base` and `ca_cert_pem`, `explicit_url` holds `url` and `ca_cert_pem`, and `inline` holds `keys`. This configuration outputs `jwks` for every listed issuer:

```hcl
data "anthropic_federation_issuers" "all" {}

output "issuer_jwks" {
  value = data.anthropic_federation_issuers.all.items[*].jwks
}
```